A graduate student, Anika, compares models on her simulation code by editing her Claude Code preferences file, running an experiment, and editing the file back. Twice she has forgotten the last step.

Claude Code lets her try a value for one session without saving it, by setting the value at startup. There are three ways:

* The `--settings` flag takes a key as JSON, inline or as a path to a file.
* Some keys have their own flag, such as `--model` for `model`, or `--effort` for `effortLevel` and `modelSettings`.
* A key's paired environment variable can be exported before running `claude`, such as `ANTHROPIC_MODEL` for `model`.

For her comparison, Anika can start Claude Code with `--model` or export `ANTHROPIC_MODEL` first, and her settings files stay untouched. `--settings` has limits: it can't set `Managed` or `Global config` keys or some user settings keys, such as `prependPlugins`.